At a logistics company, an admin keeps a spreadsheet to work out what Claude does in each Slack channel. One tab holds organization-wide values, one holds workspace overrides, and one holds channel overrides, and he merges them by hand.

The Claude Tag API, in beta for Claude Enterprise organizations only, does that merge. A channel's Claude Tag settings can come from three levels: the channel itself, its workspace, or the Slack defaults, which are the organization-wide values set in claude.ai. When he reads a channel with `include_inherited` set to `true`, the API combines the levels into a `settings` object and names the origin of each value in a `sources` object.

One response might show instructions from the Slack defaults, Claude turned off by the workspace, and a model chosen by the channel. With values and origins side by side, he can check that Claude follows company policy.